**Decision guide: which `thinking:` value to send from PHP**

In the Anthropic PHP SDK, the `thinking:` argument of `$client->messages->create()` controls extended thinking, the reasoning Claude does before answering. The valid values depend on the model.

*Claude Opus 5.6, Claude Sonnet 5.6 or Claude Opus 5.5.* Thinking cannot be turned off. Leave `thinking:` out or send `['type' => 'adaptive']`; the two are equivalent. The value `['type' => 'disabled']` produces a 400 whatever the effort level, and a thinking budget produces a 400 as well.

*Claude Opus 5.* Thinking is on unless you say otherwise, so a request without `thinking:` runs adaptively. You may send `['type' => 'disabled']`, but only when effort is `high` or lower. At `xhigh` or `max`, the disabled setting returns a 400.

*Opus 4.8 or Opus 4.7.* A missing `thinking:` argument means no thinking at all. Send `['type' => 'adaptive']` explicitly when you want reasoning.

*Any other Claude 4.6+ model.* Choose adaptive thinking, the recommended mode for Fable and Mythos 5/5.1/5.2, Opus 4.6+ and Sonnet 4.6+. Claude judges for itself whether a request needs thought and how far to take it.

*Models older than the 4.6 generation.* These take a fixed token budget:

```php
thinking: ['type' => 'enabled', 'budgetTokens' => 2048],
```

The budget has a floor of 1024 and has to stay below `maxTokens`, so the value above would be valid alongside `maxTokens: 16000`.